**Well-known URI probing in MCP authorization discovery**

Well-known URI probing is the fallback that an MCP client uses to locate protected resource metadata, the document in which an MCP server lists its authorization servers. In the Model Context Protocol (MCP) specification 2026-07-28, it applies when the server's `401 Unauthorized` response supplies no `resource_metadata` value in a `WWW-Authenticate` header. The client then constructs `/.well-known/oauth-protected-resource` URIs on the MCP server and requests them. When the header does supply a URL, the client must use that URL instead.